Priya is building a Windows desktop app for online piano lessons, and she wants one clear place that creates the object handling her video windows and one place that frees it.

The Zoom plugin for Claude (`partner-built/zoom-plugin` in `anthropics/knowledge-work-plugins`) shows such an arrangement in the Windows rendering example of its Video SDK skill. `MyDelegate` derives from `IZoomVideoSDKDelegate`, the interface whose callbacks receive session and user events. It owns a `VideoCanvasManager`, the example's helper class for video windows and subscriptions. The constructor builds the manager from the parent window `HWND` and the `IZoomVideoSDK*`, and the destructor deletes it, so the manager lives exactly as long as the delegate.

```cpp
class MyDelegate : public IZoomVideoSDKDelegate {
private:
    VideoCanvasManager* m_videoManager;

public:
    MyDelegate(HWND parentWindow, IZoomVideoSDK* sdk) {
        m_videoManager = new VideoCanvasManager(parentWindow, sdk);
    }

    ~MyDelegate() {
        delete m_videoManager;
    }
    // ... other callbacks
};
```